**Once threshold compaction has happened, what does the prefix check still look at?**

The prefix check, run by Claude models with preserved thinking such as Claude Opus 5.6, confirms that the content before each thinking block hasn't changed. After a compaction block created at a token threshold, its scope narrows. The API compares the messages from that compaction block onward, together with `system` and `tools`.

Async tools add to that. For each tool call that was still running at the compaction block, the API also compares the call and the last result it had before the block. Keep those unchanged even though they come earlier. These rules are for threshold compaction; on-demand compaction has separate conditions.